**Q: We need webhooks for our Managed Agents, thinking block-binding controls, and OpenTelemetry traces of API calls. Do those work on Claude Models on Google Cloud (Anthropic managed)?**

You can't take any of the three for granted. Managed Agents webhooks and thinking block-binding controls (`thinking.block_binding` with `input_transformations`) are both unconfirmed on this platform, meaning that support hasn't been verified either way. Check each feature's current documentation page. If it doesn't name Claude Models on Google Cloud (Anthropic managed), treat the feature as unconfirmed and test it before you rely on it.

OpenTelemetry tracing has a conditional status. Destinations for API spans are available on this platform only if Anthropic's API tracing page names it. A mention of Vertex AI doesn't count, since that is Google's separately operated platform.